**Claude Haiku 5.5: compact between tasks, before 100,000 tokens**

Claude Haiku 5.5 on the Messages API prices a request differently once its prompt passes 100,000 tokens. Beyond that point, every token of the request costs 5 times as much, and output tokens are included. Cache reads and cache writes both count toward the 100,000. To stay on the lower price, compact a long conversation between tasks while its prompt is still under the threshold.